With the `inline-tools-2026-09-15` header, in beta on the Claude API from September 22, 2026, tools can be defined in a mid-conversation system message. Three edits became possible that way: adding a tool, changing a tool's schema, and moving a server tool to a newer version. None of them requires editing `tools`, and none invalidates the prompt cache. Adding and removing tools by reference falls under this header as well.